**Why users lose access and need to sign in again during a sales-assisted Claude migration**

Members of an organization moving from a Claude Team plan to Enterprise through the Anthropic sales team should expect a short period without Claude, lasting as long as provisioning is underway. Afterward, their sessions may still hold cached legacy settings. Logging out and back in clears those and refreshes the session, a step meant for admins and standard users alike. Both the interruption and the fresh login are expected parts of the sales-assisted Enterprise cutover.